**Splitting a documentation overhaul among many agents**

Updating the docs for dozens of services is work that fans out: there are many separate pieces, and they can be handled in phases by a team of agents. Claude Managed Agents, currently in beta, calls this arrangement dynamic workflows. Planning such a run includes setting a budget on the session, since tokens are consumed by each participating agent. The budget amount is given in cents, where a value of "500" equals $5.